Comparing a private plan with shipped code takes two kinds of access. In an illustration from Anthropic, the merged pull requests are reachable through a GitHub connector attached to the Slack channel #checkout-migration, while the planning doc opens only for Priya, the requester. Claude formerly would have stopped at the doc. It now goes through Priya's own Google Drive connector, apart from the channel's work, and reports both the finished and the remaining items. Mixing shared and personal connectors this way is a Claude Tag capability.